A new hire building a coverage tracker finds one company's report labeled "1Q24" and another's labeled "First Quarter 2024." She isn't sure whether these are different kinds of reports or different ways of writing a quarter's name.

The earnings-analysis skill's workflow, in the earnings-reviewer plugin of Anthropic's anthropics/financial-services repository, notes that companies use different terminology and tells Claude to recognize the patterns. It groups "Q1 2024," "Q1 FY24," "First Quarter 2024" and "1Q24" together, and likewise "Third Quarter Fiscal 2024," "Q3 FY2024" and "3Q FY24."

Release titles vary as well. The workflow's examples are "[Company] Reports Q3 2024 Results," "[Company] Announces Third Quarter Fiscal 2024 Financial Results" and "[Company] Q3 Revenue Grew 15% Year-over-Year." Which months a label covers still depends on each company's fiscal calendar.